**Keeping tool result details after they are cleared**

Some long agent workflows on the Claude API have two needs that conflict: the conversation would outgrow the context window, yet Claude still depends on details from tool results it received much earlier. Consider a job that edits a large number of files, where Claude has to know which changes are already done. Claude can record a summary of finished changes in memory files and consult it after the old results are gone. This pattern combines context editing (in beta), which clears the old results, with the memory tool, which provides the files.